Aisha leads the API team in a monorepo. Her team follows a multi-step routine for adding an endpoint, and she wants Claude Code to know it. She pasted the routine into the repository's root CLAUDE.md, and now frontend developers carry those steps in context during every session, even when they are adjusting a button.

Per-directory skills suit this case. In Claude Code, they give Claude procedures specific to one area, and they load only when relevant. Aisha moves the routine into a skill inside her package, while the frontend team keeps its own procedures in its package:

```text
monorepo/
  packages/
    api/
      .claude/skills/
    web/
      .claude/skills/
```

The endpoint procedure now lives under `packages/api/.claude/skills/`. In a large single-tree codebase, she would substitute a subsystem directory such as `src/backend/` or `lib/core/` for `packages/api/`.